Two features in a publishing tool call the Claude API, and both have slow outliers. Headline suggestions are usually quick but sometimes hang on ordinary input. Manuscript critiques are slow whenever the manuscript is huge. The developer is considering launching a duplicate request whenever either runs late.

A duplicate started at a deadline, keeping the first to finish, is a hedged request. Hedging is expected to help mainly where slow tasks come from sampling variance or stalls, which describes the headline feature. Where tasks are slow because they are long, the second attempt is long too, so hedging the critiques would likely add cost with little gain.

The developer should first establish why each feature's slow tasks are slow, then hedge only where stalls or variance explain it and the operation is safe to run twice.